**`user_profile_not_billable` as a verdict on your credential**

When `user_profile_not_billable` (HTTP `403`) comes back in Claude Platform linked billing (beta), the first thing to inspect is what the request authenticated with. The Claude API accepts two credentials for billing a customer: your OAuth app's operator service account, or a customer's access token. It refuses everything else. That includes an API key that isn't bound to a service account, and a service account that operates no OAuth app, such as an operator you have since replaced. The remedy is to correct the request; a new link from the customer won't help.